**Claude Code tells me "This organization has been disabled," but my subscription is paid and active. Doesn't an active subscription mean Claude Code always uses my subscription login?**

Not necessarily. The error describes the credential that Claude Code actually sent: the API rejected the request because that credential belongs to a disabled organization.

The credential in question can be an API key that overrides your subscription login. In that case, your subscription can be perfectly healthy while requests go out under a key from a different, disabled organization. To fix it, find the credential Claude Code is sending and replace it. Claude Code's error reference has an entry titled "This organization has been disabled" that covers how to find and replace it.